**Q: We set some extra headers through `ANTHROPIC_CUSTOM_HEADERS`. Does Claude Code include them when it fetches `/v1/models` from our gateway, and who wins if the names collide?**

They are included in the gateway model discovery request, the startup call that adds gateway models to Claude Code's `/model` picker. On a collision, a custom header with a non-empty value is sent in place of the built-in header that shares its name. Names match case-insensitively, so a custom `X-Api-Key` replaces the built-in `x-api-key`. Company sign-in is the exception: Claude Code then drops a custom `Authorization` or `x-api-key` header. Also, a credential provided only through custom headers isn't enough, because Claude Code skips discovery when neither built-in credential header's value resolves.